**I set `CLAUDE_GATEWAY_IDP_CONNECT_BY_HOSTNAME=1` on our Claude apps gateway. Can I now block every CONNECT to an IP address at the proxy?**

Not if you use certain other destinations. That variable (v2.1.331 or later, used with `oidc.use_proxy: true`) makes the gateway hand the forward proxy your identity provider's hostnames. The gateway still connects by IP address to these:

- `provider: anthropic` upstreams
- the Workload Identity Federation token exchange for those upstreams
- `telemetry.forward_to` destinations

If your `gateway.yaml` has any of them, allow `CONNECT` to those hosts' IP addresses in the proxy. Separately, because the gateway no longer checks the address a proxied identity provider hostname resolves to, the proxy has to refuse names that resolve to loopback, unspecified (`0.0.0.0`), link-local, or cloud metadata addresses.